Tomasz teaches guitar and has to announce new class times to his Poptin subscribers. He wants help building the email, a check that it is ready to go out, and a chance to say yes before it reaches everyone.

The `manage-poptin-email-campaigns` skill, part of the Email Campaigns & Newsletters - Poptin plugin in the Claude marketplace, covers each step. It creates, edits and designs Poptin email campaigns, which takes care of the draft. It reviews launch readiness, which is the check Tomasz wants. It sends approved tests, and it sends or schedules campaigns with confirmation, so the announcement goes out or gets scheduled with his confirmation. If his class times change again, the same skill pauses, resumes or deletes existing campaigns.